**Meta-summarization**

Meta-summarization is a chunking method for summarizing long legal documents with Claude. It has three steps. First, the document is broken into smaller, manageable chunks. Next, each chunk is processed separately to produce its own summary. Finally, the chunk summaries are combined into a meta-summary that covers the entire document. The technique is an advanced strategy for improving summarization performance on the Claude API beyond standard prompt engineering.